`clear_all_memory()` is a method of `MemoryToolHandler`, the client-side handler for Claude's memory tool in the Claude Cookbook's Python memory notebook. It deletes all memory files. The notebook calls it before its first demo session so that repeated runs start clean and give consistent results.

```python
from memory_tool import MemoryToolHandler

memory = MemoryToolHandler(base_path="./demo_memory")
memory.clear_all_memory()
```

Think carefully before doing the same in production, since the call permanently removes learned patterns. Consider selective deletion, or organize memory into project-specific directories.